Running `ant apply .` applies every resource file in a project directory at once. A code-review project for the Claude API might contain:

```text
agents/reviewer.md
agents/lead.md
skills/pr-summary/SKILL.md
environments/cloud.yaml
memory_stores/review-notes.yaml
deployments/nightly.md
```

Afterward the lockfile, `claude-lock.json`, has an entry for every file in the project. `ant apply` requires `ant` CLI 1.30.0 or later, and 1.40.0 or later when an agent such as `agents/lead.md` lists `./reviewer.md` by path under `multiagent.subagents.predefined_agents`.